While a podcast-editing agent trims silences, the host types, "keep the laugh at the intro." The app currently cancels the run and starts over.

The Claude Messages API avoids the restart: after the `user` message that delivers the tool results, append a `role: "system"` message relaying the host's words, and Claude can fold them into the work in progress.

```json
{
  "role": "system",
  "content": "The user sent the following message while you were working: keep the laugh at the intro."
}
```

Claude Sonnet 5.5 and Claude Haiku 5.5 are the exceptions. They might treat a system message right after a tool result as untrusted and ignore it, so on those models the words go in a `text` block after the last `tool_result` in the same `user` message.

Only input from this conversation's own end user should be relayed in the system role. A transcript returned by a tool, a retrieved show-notes document, or any other third-party content stays in `tool_result` blocks.